Compaction serves two purposes for long-running Claude conversations and tasks. First, it extends the effective context length: as the context window limit approaches, older context is summarized so that the work can continue. Second, it keeps the active context small. That second effect matters because response quality degrades as a conversation grows, and compaction counters the growth by replacing older content with a concise summary. Threshold compaction, in beta on Claude Platform, does this automatically at a token threshold set on the request.